Claude Code treats an MCP server as a channel (research preview), and registers a listener for its events, when it finds one particular experimental capability. In TypeScript, import `Server` from `@modelcontextprotocol/sdk/server/index.js` and `StdioServerTransport` from `@modelcontextprotocol/sdk/server/stdio.js`, then build and connect the server:

```ts
const mcp = new Server(
  { name: 'webhook', version: '0.0.1' },
  {
    capabilities: { experimental: { 'claude/channel': {} } },
    instructions: '...',
  },
)
await mcp.connect(new StdioServerTransport())
```

The key that Claude Code looks for is `claude/channel`, given here with an empty object as its value. On Team and Enterprise plans, the organization has to enable channels explicitly.